On a re-run without `--tunnel-id`, `setup init` looks to its output destination. If a tunnel ID is already stored there, the command reuses it and does not create another tunnel. `setup init` is the provisioning subcommand of the setup component for MCP tunnels on Claude Platform (research preview), and the destination is whatever `--output` names.

```bash
setup init --api-url <claude-api-base-url> --output dir:/path   # creates a tunnel
setup init --api-url <claude-api-base-url> --output dir:/path   # reuses the stored ID
```